**Quiet stream or broken connection in MCP push delivery**

Silence on a long-lived push stream is ambiguous: there may be no events, or the connection may be gone. The server faces the same doubt and could keep upstream resources for a client that has left. The Model Context Protocol Events extension proposal (SEP-3415, created 2026-10-05) settles both with mandatory periodic keepalives on every `events/stream` stream. Their arrival shows the client that the connection is alive, and a failed write tells the server to free the subscription and whatever upstream resources back it. These messages use the method `notifications/events/heartbeat`.